**Q: AWS API MCP Server tool count: just two?**

Correct, there are two. The Claude marketplace listing for the AWS API MCP Server names these tools:

- `suggest_aws_commands`
- `call_aws`

A tool here means a named function that the server makes available to an AI assistant. The server's purpose is to let assistants manage AWS resources with AWS CLI (command-line interface) commands, and `suggest_aws_commands` and `call_aws` make up the full set of tools that its listing shows.